**`blocked_domains` adds up, `allowed_domains` intersects**

`blocked_domains` and `allowed_domains` are the two kinds of host list on the `web_search` and `web_fetch` tools of Claude Managed Agents (beta), and they merge differently when several apply to one thread of a multiagent session. The `blocked_domains` lists add together, so a host on any of them is unreachable. For `allowed_domains`, the tool can reach a host only if every list covers it. If one allow list holds `example.com` and another holds `docs.example.com`, the thread reaches `docs.example.com` but not `api.example.com`.